# Troubleshooting MCP prompts

These entries apply to Model Context Protocol (MCP) specification version 2026-07-28, where prompts are templates that servers expose to clients.

## A request copied from an example has no `_meta`

Short examples of `prompts/list` and `prompts/get` in the specification omit the `_meta` request metadata for brevity. A real request MUST carry the required `_meta` fields. The metadata keys are `io.modelcontextprotocol/protocolVersion`, `io.modelcontextprotocol/clientInfo` and `io.modelcontextprotocol/clientCapabilities`.

## `prompts/get` returned no messages

Check whether the reply is an `InputRequiredResult`. A server MAY send one to say that it needs more input before it can resolve the prompt, using the multi round-trip requests mechanism. Retry the request with `inputResponses` in its parameters. Include `requestState` as well if the server supplied it.

## The client never hears about new prompts

Look first at the server's `DiscoverResult`. Any server with prompt support MUST declare the `prompts` capability there, and `listChanged` states whether it will emit change notifications:

```json
{
  "capabilities": {
    "prompts": {
      "listChanged": true
    }
  }
}
```

Next, check the client's subscription. The method `notifications/prompts/list_changed` is directed at clients that have opened a `subscriptions/listen` stream with `promptsListChanged: true`. In the specification's example, the notification carries `io.modelcontextprotocol/subscriptionId` with the value `"listen-1"` inside `params._meta`.

The requirement level also matters. Sending the notification is a SHOULD for servers that declared `listChanged`, not a MUST. After a notification arrives, the client sends `prompts/list` again to get the updated prompts.